**What do Grok Build's cloud agents do, and which operating systems can they work on?**

The Claude Marketplace listing for Grok Build, an AI coding platform, says its cloud agents scale to the size of the work. They plan a team's backlog and clear it in parallel, which the listing presents as a way to ship large projects in less time. For operating systems, the agents have VMs (virtual machines) for Mac, Windows and Linux. The listing claims that with those VMs the cloud agents "can work on any app or take on any migration". Both the scaling and the breadth of apps and migrations are Grok Build's claims as stated in that listing.